**Programmatic tool calling: overhead paid, tokens saved**

Programmatic tool calling on the Claude API has a cost side and a benefit side. The feature lets Claude write code that invokes a developer's tools from inside a code execution container, and it requires code execution tool version `code_execution_20260120` or later. The cost is small and fixed: the container has to start, and Claude has to generate the script. The benefit can be large, since fewer tokens go to tool results and fewer round trips pass through the model. Neither side wins automatically, because the shape of the workload determines whether the exchange is worthwhile.